**Q: We call Claude through the OpenAI-compatible endpoint instead of the Messages API. Does that traffic show up in OpenTelemetry at all?**

It does. The Claude API emits a span named `anthropic.chat.completions.create` for each authenticated request to its OpenAI-compatible endpoint, `POST /v1/chat/completions`. The API is the source of this span. Treat it as a variant of the API's `anthropic.messages.create` span, the one for Messages API requests. The two are the same apart from the requests that produce them, their children and a few attributes, such as `gen_ai.response.finish_reasons`. Under the chat completions span you find one `anthropic.model_request` span for each model request.